**The input-token lever and its three methods**

The input-token lever lowers Claude API latency by giving the model less to read, and it has three methods. Trimming cuts prompt parts the task does not use, sizes images to the task and applies context editing, which clears older content on the server. Deferring uses tool search for tool definitions and skills for instructions. Efficient access uses tools that return only what is needed, or code execution over files. Any of them can add a call or tokens elsewhere, so an eval, a test on the real workload, decides which stay.